**Q: Anything Claude makes next to the chat counts as an artifact, right? So the file it built me for PowerPoint is one?**

No, that's a common mix-up. Claude can produce things beside the chat that aren't artifacts, such as a file for you to download or to export to other places like PowerPoint or Google Docs. What makes something a Claude artifact is its page, which you can share with teammates and edit with them right inside Claude.

Decide by where the work will live. If coworkers need to open it and edit it with you in Claude, ask for an artifact, such as a Claude Slides deck. If you only need something to take into PowerPoint, ask Claude for a file.